**When `setPermissionMode("auto")` fails**

`set_permission_mode("auto")` (Python) and `setPermissionMode("auto")` (TypeScript) ask a Claude Agent SDK session to enter auto mode, in which a classifier model allows or blocks actions such as shell commands. Either call fails if the session's active model is one that auto mode doesn't support. The failure carries this message:

```text
Cannot set permission mode to auto: auto mode unavailable for this model
```

Switch to a supported model before making the call.